# Briefing: The Zoom Plugin's Diagnostic Checklist for the Linux Video SDK

**Subject.** The Zoom plugin in anthropics/knowledge-work-plugins gives a thirteen-item quick diagnostic checklist for apps built on the Zoom Video SDK for Linux.

**Host and libraries.** PulseAudio should be installed and configured, the Qt5 libraries copied from the SDK, the Qt5 symlinks created, and `LD_LIBRARY_PATH` set correctly. The file `~/.config/zoomus.conf` has to exist and contain a `[General]` section with the line `system.audio.type=default`; if it is missing, SDK initialization returns error 7.

**Token and domain.** The JWT must be valid and unexpired, and the session name must match its `tpc` claim. The plugin's Python sample builds the token with `jwt.encode(payload, SDK_SECRET, algorithm="HS256")`. Its payload holds five fields: `app_key` (the SDK key), `iat` (current time minus 30 seconds), `exp` (current time plus 7200 seconds), `tpc` (exactly the `sessionName`) and `role_type` (0 for a participant, 1 for a host). The domain should be `"https://zoom.us"`, protocol included.

**Application code.** All delegate methods should be implemented, subscriptions made in the correct callbacks, and heap memory mode enabled. The app should run a GLib main loop rather than a while/sleep loop.

**Threads.** SDK calls belong on the main thread only, with `g_idle_add()` used from background threads. That function is thread-safe and places work on the GLib main loop. In the plugin's pattern, the background thread allocates a context struct and calls `g_idle_add(executeOnMainThread, ctx)`, where `executeOnMainThread` is a callback that makes the SDK calls, deletes the context and returns `G_SOURCE_REMOVE`.